**Q: My understanding is that any Claude Code command hook can write to `$CLAUDE_ENV_FILE`. Is that so, and what other variables do I get?**

That one is restricted: `$CLAUDE_ENV_FILE` is for SessionStart only, the event that runs when a session begins. The hook-development skill in Anthropic's plugin-dev toolkit lists four environment variables for command hooks, which are hooks that execute bash commands:

- `$CLAUDE_PROJECT_DIR` holds the project root path.
- `$CLAUDE_PLUGIN_ROOT` holds the plugin directory and is the one to use for portable paths.
- `$CLAUDE_ENV_FILE` is where a SessionStart hook persists environment variables.
- `$CLAUDE_CODE_REMOTE` is set if the hook is running in a remote context.